**Enabling remote browser sessions in Claude Code**

Running browser automation remotely through Browserbase from Claude Code takes a configuration step from the user first. Two environment variables have to be set, named `BROWSERBASE_API_KEY` and `BROWSERBASE_PROJECT_ID`. Setting them enables remote sessions in Stagehand, the Claude marketplace plugin that lets users control a web browser through natural language.